**The `allowedProviders` key in Claude Code**

`allowedProviders` is a key in Claude Code's endpoint-managed settings that limits which API providers a managed machine may use. It requires Claude Code v2.1.285 or later. The value is a list of provider names, as in this `managed-settings.json`, which permits Amazon Bedrock alone:

```json
{
  "allowedProviders": ["bedrock"]
}
```